Owen works on a floor-plan editor for estate agents. He wants an automated session to grab a wall on the canvas and keep holding it, rather than pressing, dragging and letting go in one motion.

The browser toolset in the Claude beta Messages API has an action for the first half of that gesture. `left_mouse_down`, with input type `BetaBrowserLeftMouseDownInput`, presses the left mouse button at a viewport coordinate and holds it. Its `target` field is a `BetaBrowserCoordinateTarget`: a point in viewport pixels, with `x` counted from the left edge and `y` from the top edge, both at least 0.

```json
{
  "target": {"type": "coordinate", "x": 250, "y": 180}
}
```

Because the button stays held, `left_mouse_down` is paired with `left_mouse_up`, which releases it. Together the two actions perform a custom drag.